A meal planning chat returns immediately with no reply when a user sends a new question on a session that has earlier turns. Its client replays the session history to catch missed events, meets a pause from an earlier turn, and takes it as the end of the current one.

In Claude Managed Agents that pause is a `session.status_idle` event, and old ones stay in the history. Before sending the new `user.message`, the client lists them with the `types` filter and marks their IDs as handled. In Python, with the beta sessions API:

```python
for event in client.beta.sessions.events.list(session.id, types=["session.status_idle"]):
    seen.add(event.id)
message = {"type": "user.message", "content": [{"type": "text", "text": text}]}
client.beta.sessions.events.send(session.id, events=[message])
```

`seen` is the set of event IDs that the handler skips. With the earlier idle events in it, a previous turn's pause can't finish the new turn during the replay.